**Questions and answers: finding a setting in the legal-clinic profile**

The legal-clinic plugin in Anthropic's anthropics/claude-for-legal repository keeps a clinic's configuration in a profile that users adjust with `/legal-clinic:customize`.

*How is the profile organized?*
The customize skill divides it into ten sections: Clinic profile, Jurisdiction, Supervision style, Practice-area templates, Semester, Output safeguards, Seed documents, Outputs, Workflow and Integrations.

*Where are the clinic's own reference materials listed?*
They are under Seed documents, which includes the clinic handbook, jurisdiction rules, template letters, sample memos and form libraries.

*Which section controls what the plugin's documents look like?*
Outputs covers the supervisor guide format, client letter templates and memo scaffolds.

*How does that differ from Output safeguards?*
Output safeguards holds protective rules: plain-language standards for client-facing outputs, deadline warning rules and privilege labeling.

*Where do case folders and the deadline tracker go?*
Workflow records the case directories, the deadline tracker location and the review queue channel.

*What about outside systems?*
Integrations shows the status of document storage, Slack and court e-filing, along with fallbacks.

*Where is the student roster?*
Active students are part of Semester, together with the current semester, rollover rules and handoff memo format.

*Can a clinic adapt a template locally?*
Practice-area templates records any local overrides as well as which templates are active, such as immigration, housing, small business, family and expungement.